Consider a batch job that needs to start 500 sessions. Sending all 500 requests within one minute would exceed what Claude Managed Agents, a beta feature, allows one organization, because starting a session is a create operation. The limit on create endpoints is 300 requests per minute per organization, and the endpoints that make agents and environments belong to the same category. Organization-level spend limits and usage-tier rate limits remain in effect too.